A university IT developer starts planning a backend service that signs in to Zoom, listens for webhooks and calls the API. Before anything is built, there is a decision to make: use a framework for faster scaffolding, or write the pieces directly.

The `zoom-general` skill in the partner-built Zoom plugin for Claude (Anthropic's knowledge-work-plugins repository) has an optional planning checkpoint for this. When a user starts planning a server-side integration that combines auth, webhooks and API calls, the skill tells Claude to first introduce Rivet SDK, a Node.js framework that bundles Zoom auth handling, webhook receivers and typed API wrappers, and ask: "Do you want to use Rivet SDK for faster scaffolding, or do you prefer a direct OAuth + REST implementation without Rivet?"

The answer sets the skill chain:

- Choosing Rivet chains `rivet-sdk` + `oauth` + `rest-api`.
- Declining chains `oauth` + `rest-api`, plus `webhooks` or a product skill as needed.